**Can Claude Tag read through #design-review if I ask it from a different channel?**

Only by searching, unless Claude has been added to #design-review. While working on a task, Claude Tag (Claude in your Slack workspace) can search the workspace's other public channels by keyword, much as you would with Slack search. That lets it find individual messages matching a term. Reading a channel's full history is different: Claude can do that only in channels it has been added to. If you need it to go through the whole history, add it by running `/invite @Claude` in that channel's message box, not inside a thread.